**`ResolvedClusters` and `client.messages.parse()`**

`ResolvedClusters` is the Pydantic model that the Claude Cookbook knowledge graph guide uses as the structured output schema for entity resolution, the merging of name variants. It holds a list of `Cluster` objects, each with a `canonical` name and its `aliases`. The Anthropic Python SDK call passes it as `output_format`, runs on `claude-sonnet-5-5` with `max_tokens=4096`, and exposes the typed result at `response.parsed_output.clusters`. Below, `prompt` stands for the filled-in clustering prompt.

```python
SYNTHESIS_MODEL = "claude-sonnet-5-5"

class Cluster(BaseModel):
    canonical: str
    aliases: list[str]

class ResolvedClusters(BaseModel):
    clusters: list[Cluster]

response = client.messages.parse(
    model=SYNTHESIS_MODEL,
    max_tokens=4096,
    messages=[{"role": "user", "content": prompt}],
    output_format=ResolvedClusters,
)
clusters = response.parsed_output.clusters
```